Each quarter Beatriz counts course completions at her seasonal tour company. This quarter the total dropped, and badges earned in spring by two guides are missing from her view.

Claude Academy Org reports cover current members only. When someone leaves the organization, their rows disappear from the report, including past completions and badges. The guides left when the season ended, so their rows went with them. If they rejoin with the same Claude account, the rows reappear.

A different case can't be reversed. If a learner deletes their Academy data or their Claude account, their rows are deleted permanently.

Beatriz should read the report as a picture of current membership and not as a fixed history. She can ask returning guides to use the Claude account they had before, and use the report's CSV download when she wants a quarter's figures on file.